**Fallback credit and self-built retries**

Fallback credit concerns one situation on the Claude API: a request ends with the stop reason `refusal`, and the developer's own code resends it to another Claude model. In that situation the credit can save the developer from paying the prompt-cache cost twice. It is not universal, so a team should confirm where fallback credit works before counting on the saving in a custom retry path.